A developer building a network-troubleshooting console reads that Claude can think between tool calls and assumes this is the text to show technicians as a running status. The design calls for one line per step with no reasoning on screen.

Two different things can sit between tool calls. Interleaved thinking is Claude's reasoning at those points. Progress updates are short notes, written for the person watching, on what Claude found and what it does next; they are not reasoning. A single response may contain either one or both together.

The console needs progress updates. On the Messages API, with a supported model such as Claude Opus 5.6, the request sets `thinking.display` to `"updates"` and sends the `thinking-display-updates-2026-08-18` beta. That value fills in the update blocks while reasoning blocks stay empty, so showing every thinking block that has text yields only status notes.